A warehouse inventory agent on Claude Opus 5.6 gets a one-turn hint to check the overflow shelves. The developer expected the hint to last until the human clerk spoke again, yet it stopped reaching the model as soon as the first stock lookup came back.

This follows from how `clear_at: "next_user_message"` works in the Messages API. Setting it on a `role: "system"` message makes the message turn-scoped: the model receives its text only while no `role: "user"` message appears later in `messages`. A user message made up solely of `tool_result` blocks counts, so returning the lookup result ended the hint.

To keep the hint in view through a client-side tool loop, the app appends it again after each `tool_result` message. The feature is in beta and requires the `mid-conversation-system-clear-at-2026-08-21` header.